# Practice problems: the life of an async tool call

These problems concern async tools on the Claude Messages API, where an application gives a slow custom tool call a `tool_result` with `status: "running"` and sends late results for the same call afterward.

**Problem 1.** A deploy job prints a cleanup line a minute after its final result was sent. Should it go out as one more late result?

*Answer.* No. A call takes nothing after its final result, so that line is dropped.

**Problem 2.** A slow lookup tool returns `tool_reference` blocks. Can it answer with a running result and send the blocks later?

*Answer.* It can't. Those blocks are the one kind of ordinary `tool_result` content that running and late results exclude. Let the tool finish, then send them in a single final result that is the call's first result.

**Problem 3.** An agent shortens `messages`. Call A is running and has three results so far. Call B has ended, and its final late result is still in the history. What must survive?

*Answer.* Call A stays with all three results. Call B stays with its first result for as long as a later result of B is present.

**Problem 4.** The `deploy` tool was used asynchronously, and Claude should no longer call it. What are the options?

*Answer.* Its definition remains in the requests either way. With mid-conversation tool changes, which are in beta, withdraw it through a `tool_removal` block. On a model without that feature, reply to each further call like this:

```json
{
  "type": "tool_result",
  "tool_use_id": "toolu_15",
  "content": "The deploy tool is no longer available.",
  "status": "failed"
}
```